A task ID mapping, in the Model Context Protocol (MCP) proposal SEP-1686 (created 2025-10-20), links a client-generated task ID to a workflow system's internal identifier. It places three requirements on the server: persistent storage, typically a simple key-value store; keeping the mapping for the task's keepAlive duration, the period that governs result retention; and handling lookups for task status and result retrieval. The proposal judges this typically minor work that can use databases or key-value stores the server likely already has. SEP-1686 is a historical record of experimental tasks in the `2025-11-25` specification.